Mei is writing a Claude Code skill that should tell Claude which Node version her machine has. She formatted the line like a config entry, and Claude keeps seeing the raw backticks:

```markdown
NODE=!`node --version`
```

The cause is a placement rule in dynamic context injection, the skill feature that runs a `` !`<command>` `` placeholder and swaps in its output before the content reaches Claude. Claude Code recognizes the inline form only when the `!` opens a line or comes right after whitespace. Here it follows `=`, so the placeholder stays as literal text and the command never runs.

Putting whitespace before the exclamation mark solves it:

```markdown
Node version: !`node --version`
```

Moving the placeholder to the beginning of its own line works too.